# Decision guide: skill, scheduled task or connector in Claude?

Three Claude components are easy to confuse when building a team workflow. These questions separate them.

**Should the work start when a person asks for it?** Build a skill, a set of instructions that tells Claude how to do a specific task. It runs when someone triggers it.

**Should the work happen on its own at set times?** Use a scheduled task, a saved prompt that Claude runs automatically with the same access as any other task. A typical case is a pipeline digest that runs daily at 8am and posts to Slack. There are two ways to make one:

- Go to Scheduled in the sidebar, give a prompt and pick a schedule.
- Ask Claude. Wording as plain as "every day at 6am" is enough, and this is how most scheduled tasks are created.

**Does the work need authenticated access to another system?** Use a connector, which makes a tool such as Google Drive, Salesforce or GitHub accessible to Claude. Do not solve the problem by writing an API key into a skill, because skills should never hold credentials. Teach that rule to the champions who build skills for their departments, and check for it when vetting skills.

**Will a connector expose the whole company's data?** No. Three gates must be open before Claude can use one for a given person:

1. An admin has enabled it org-wide.
2. The person's role includes it.
3. The person has linked their own account, unless managed authorization is set up through the organization's identity provider.

Even then, Claude is limited to data that this person already has permission to access.